**Engineers sign in to the same MCP server from inside our network**

*Some teammates use Claude Code on their own computers against our internal MCP server, and others will use claude.ai through an MCP tunnel. Which OAuth method suits that mix?*

Choose **Tunnel OAuth configuration**. Claude Enterprise offers two methods. Split metadata edits the authorization server's metadata and the MCP server's `/.well-known/oauth-protected-resource` so that they point Claude at tunnel hostnames. Those edits reach every client that reads the two documents, and tunnel hostnames accept connections only from Claude. Claude Code on a member's computer, like any client on your own network, could no longer sign in. **Tunnel OAuth configuration** stores the URLs in the connector and leaves both documents untouched. It does need a new connector, so connected members connect again.